Marisol runs a small bakery and sends a monthly newsletter full of long, unwieldy web addresses. She wants shorter links that carry her brand, and she would like to know whether readers actually click them.

Linkly, a plugin listed in the Claude marketplace, addresses both wishes. According to its listing, it creates branded short links, tracks click analytics, and keeps the links in your docs healthy. It is powered by the official Linkly MCP connector.

To get it, Marisol opens the Linkly page in the Claude marketplace at claude.com/marketplace/plugins/linkly and selects "Add to Claude." The plugin includes two pieces: link-hygiene, a skill for auditing, shortening and tracking the links in a document, README or campaign, and the /shorten command, which shortens one or more URLs.